**Lab exercise: compare the two AWS model lists with Python sets**

Amazon Bedrock and Claude Platform on AWS both offer the browser and computer use SDK toolsets, the Python and TypeScript SDK classes through which Claude operates a browser or a desktop. On both, support is in beta and goes through the Messages API. An agent built on Managed Agents can't use the toolsets, because they aren't available there.

This exercise writes each platform's supported models as a set of display names and subtracts one from the other.

```python
bedrock = {
    "Claude Opus 5.5", "Claude Opus 5", "Claude Opus 4.8",
    "Claude Sonnet 5.5", "Claude Sonnet 5", "Claude Haiku 5.5",
    "Claude Fable 5.1", "Claude Fable 5",
    "Claude Mythos 5.1", "Claude Mythos 5",
}
platform_on_aws = {
    "Claude Opus 5.6", "Claude Opus 5.5", "Claude Opus 5", "Claude Opus 4.8",
    "Claude Sonnet 5.6", "Claude Sonnet 5.5", "Claude Sonnet 5",
    "Claude Haiku 5.5",
    "Claude Fable 5.2", "Claude Fable 5.1", "Claude Fable 5",
}
print(len(bedrock), len(platform_on_aws))
print(sorted(platform_on_aws - bedrock))
print(sorted(bedrock - platform_on_aws))
```

Predict the three lines of output before you run it.

The first line is `10 11`: Amazon Bedrock supports ten models and Claude Platform on AWS supports eleven. The second line holds Claude Fable 5.2, Claude Opus 5.6 and Claude Sonnet 5.6, the three models that Claude Platform on AWS offers for the toolsets and Amazon Bedrock doesn't. The third line holds Claude Mythos 5 and Claude Mythos 5.1, which run the toolsets on Amazon Bedrock and have no listing on Claude Platform on AWS.

Neither set contains the other, so the longer list isn't a superset of the shorter one. Eight models are common to both: Claude Opus 5.5, 5 and 4.8, Claude Sonnet 5.5 and 5, Claude Haiku 5.5, and Claude Fable 5.1 and 5.